When a session in a claude.ai project publishes an artifact, or leaves a file on a user's computer or a self-hosted runner, that output persists beyond the life of the project. For projects in the new projects experience, published artifacts and local files of this sort stay where they are after deletion. Claude Enterprise organizations should expect this from Delete project in the Compliance API, which removes neither category.